The 2026 Agentic Coding Trends Report from Anthropic closes its list of four 2026 priorities with security. The fourth item asks organizations to embed security architecture as a part of agentic system design, and to do so from the earliest stages. Like the other three priorities, the report describes it as an area that demands immediate attention from organizations planning the year.